**Decision guide: fix it yourself or report it in Claude in Chrome**

When Claude in Chrome, the Chrome extension available on paid Claude plans, misbehaves, the right move depends on the symptom. Some problems have quick local fixes and others belong in a report to Anthropic.

**Try a local fix if:**

- *The current webpage is invisible to Claude.* Reload it, confirm the extension is enabled, and verify that the site has your permission. A page with heavy JavaScript may need a moment before it is fully loaded.
- *Performance is poor.* Free browser resources by closing tabs you don't need, and consider dividing a complex task into smaller steps.
- *The extension doesn't connect to Claude Desktop or Claude Code.* Restart or update the extension before anything else. An inactive Claude in Chrome toggle in the desktop app's Connector settings calls for restarting or updating Claude Desktop. A continuing failure to reach Claude Code calls for restarting or updating Claude Code.

**Send feedback or a report if:**

- *A response was good or bad.* Use the thumbs up or thumbs down on Claude's response in the side panel.
- *Claude behaved unexpectedly.* Report suspected prompt injection, meaning malicious instructions planted in content that Claude reads.
- *The issue is technical or concerns your account.* Contact Support.

Anthropic uses this feedback to improve Claude's browser capabilities and safety measures. It is learning which websites work best with Claude, what the common failure modes are and how to prevent them, and what kinds of malicious attacks are attempted.